A developer who maintains an agency's permit system does his software work in Code within Claude Desktop (Claude for Government). He is switching computers and assumes the exported zip file will carry his source folders along.

It won't. The zip file holds the history of Code sessions without their folders, so the folders need preparing before the import:

1. Copy each folder you work in to the same place on the new computer.
2. Open each one in Code and select **Trust workspace**.
3. Then go to **Settings > Import & export**, select **Import**, then **Choose file**, and import the zip file.

The move requires an organization that allows export and import between computers, and Claude Desktop 6.6395.0 or later on both computers, with the same operating system and tenant (the agency's Claude for Government deployment).